Skill and plugin security scanning isn't available while the HIPAA configuration is applied to Claude Code (local mode) and Claude Cowork (local mode). The HIPAA configuration is what the Primary Owner of a HIPAA-ready Claude Enterprise organization applies to those two products, as a separate step from enabling HIPAA. Because the scanning does not run in that state, the organization should review each skill and each plugin itself before providing it to members.